**What event wakes a webhook-triggered worker in self-hosted Claude Managed Agents? And does the webhook replace polling?**

The event is `session.status_run_started`. It does not replace polling. It decides when polling begins: your handler wakes on that event and then starts polling the queue for work.

What you gain in this pattern of the Managed Agents beta is that no poller sits idle between runs. What you take on is a network requirement, since Anthropic has to be able to reach your webhook endpoint. If you can't expose one, use an always-on worker, which polls continuously over outbound HTTPS only. Build the handler on a Python, TypeScript or Go SDK worker, because the `ant` CLI worker can't be webhook-triggered.